Sofia owns a coffee roastery. Her brand amounts to a zip file from a freelancer, containing a logo, two fonts and a guidelines PDF, plus a wholesale deck she is proud of. She has no code repository and wants Claude's slides to match her packaging.

Upload brand files suits her. It is the way to fill in a Claude design system, the brand record Claude reuses, when the brand lives in files such as logos, fonts, a guidelines PDF, a token file, or a few finished slides or screens. Sofia adds her files, chooses Create design system, and Claude writes a first draft from them. She should include the wholesale deck: files showing the brand in use, like finished decks and product screenshots, give Claude more to work from than a guidelines PDF alone. The feature is in beta on Pro, Max, Ultra, Team and Enterprise plans, not Free.